Two engineers maintain a product-catalog cleanup agent. One wrote a system prompt telling the model to "reserve the advisor for genuine uncertainty." The other is about to add a message early in each run urging the model to ask for advice now. The agent uses the advisor tool on the Claude Messages API (beta, header `advisor-tool-2026-03-01`), which lets the executor model doing the work consult a higher-intelligence advisor model.

The second engineer's message is the mid-conversation nudge, a user message reminding an executor that hasn't called the advisor to do so. When the system prompt already contains restraint language like that quoted phrase, skip the nudge entirely, because the two instructions conflict: one says to call sparingly, and the other raises the call rate. Before adding the reminder step to an agent loop, read the system prompt, and leave the step out if such wording is there.